# Team Note: Trying a Lower Effort Level on Our Recurring Claude Work

**Proposal.** We test whether our regular tasks in Claude Chat and Cowork hold up at a lower effort level. Effort is the setting for how thoroughly Claude works through a task on its own before it returns an answer.

**What we would give up.** Reducing effort on a frontier Claude model leaves its core capabilities in place: judgment, reasoning ability and pattern recognition. The reduction comes out of time spent on things like planning, exploring alternatives more fully, re-reading and verifying the work.

**Method.** Choose three different types of task that we do regularly. Run each one at Claude's default effort and record the time it took, the completeness of the answer and the amount we had to revise. Rerun each at one level lower, then compare the results across all three types.

**Evidence that a level is too low.** Claude misses instructions, or a long piece of work wraps up before it is finished. In that case we raise effort, ask again and check whether the new answer follows the instructions.

**Evidence that a level is too high.** Any of these counts:

- Responses grow wordier with no improvement in quality.
- The work expands beyond what was requested.
- Claude arrives at a correct answer, continues verifying and ends up talking itself out of it.

When one of them appears, we lower effort and see whether the problem goes away.